Devon, a freelance photographer, has linked his accounts through Personal Finance in Claude and spent a chat going over his spending. Now he wants to take the numbers away with him, and his fallback plan is to retype them by hand into a file of his own.

Retyping isn't needed. In a chat that uses linked accounts, Claude can make plain text files, such as .csv, .md and .html, and it can display text and tables directly in the conversation. Devon might write:

```
Show my spending by category as a table, then give it to me as a .csv file.
```

He should ask for a plain text format on purpose. Once Claude has used his linked accounts in that chat, it may be unable to run code, publish an artifact, or make Word, Excel, PowerPoint or PDF files, whereas the .csv request is something it can fulfil.